**Pagination styles in the Anthropic Java SDK**

Pagination in the Anthropic Java SDK comes in an automatic form and a manual form. Both start from the page object that a list call returns, such as `client.messages().batches().list()` for Claude API message batches. The automatic form, `autoPager()`, yields individual items across all pages and fetches more pages as needed. The manual form reads the current page with `items()`, checks for more with `hasNextPage()`, and requests the following page with `nextPage()`.

```java
BatchListPage page = client.messages().batches().list();

// Automatic
for (MessageBatch batch : page.autoPager()) {
    System.out.println(batch);
}

// Manual: first page only
for (MessageBatch batch : page.items()) {
    System.out.println(batch);
}
```